**Q: Our procurement team is reviewing the Claude Security launch offer. Is the Help Center write-up the whole agreement, or are there other terms? And which wins if they disagree?**

There is a second document to review. The Claude Promotional Credit Offer Terms, at https://www.anthropic.com/legal/promotion-credit-terms, also apply to the launch offer. Among other things, they cover when credits can be forfeited and when the offer can change.

On conflicts, the Claude Help Center article "Use Claude Security" takes precedence: where the Promotional Credit Offer Terms differ from that article regarding this offer, the article controls. The offer in question gives Claude Enterprise organizations promotional credits for Claude Security, which is in beta, and it ends December 31, 2026.